Someone on an architecture firm's project portal clicks a months-old link to a Cowork conversation and sees "Session deleted." Another link opens a conversation that seems to begin in the middle.

The portal reads the Compliance API's local session messages endpoint (Claude Enterprise, sessions on users' machines), and transcript content honors the retention period. When a session's earliest calls have aged out, the transcript starts with a single `content_unavailable` placeholder whose `reason` is `retention_elapsed`, and the retained messages follow. The portal can render it as "earlier messages expired."

"Deleted" is a poor caption for 404 Not Found, which has four causes: every call has aged out, the session belongs to an organization the key cannot read, the session does not exist, or zero data retention is in effect. A malformed session ID returns 400 Bad Request instead, which points to a broken link.